A 3D-printing troubleshooter labels each answer with how much Claude thought about it. Oddly, a long diagnosis of a warped print gets a smaller number than a quick question about nozzle size. The code keeps only the last figure from the stream.

Those figures are the `estimated_tokens` values that the Claude API adds to `thinking_delta` events under the `thinking-token-count-2026-05-13` beta header. They aren't cumulative. Each one is the approximate number of reasoning tokens since the last estimate, so a running total comes from adding them. An event with no estimate has `null`, which this Python code skips:

```python
if delta["type"] == "thinking_delta":
    estimate = delta.get("estimated_tokens")
    if estimate is not None:
        total += estimate
```

Values of 150, `null` and 90 give a total of about 240. The feature is in beta, and billed tokens come from `usage`, not from this sum.